**Native messaging host errors on Windows**

The native messaging host is part of Claude Code's Chrome integration: Claude Code installs its configuration file the first time Chrome integration is enabled, and Chrome reads that file on startup. On Windows, the native messaging host can crash on startup. When that happens, try reinstalling Claude Code, which regenerates the host configuration.